An editor at a trade newsletter has been testing a browser-based research assistant and finds its briefs too long and too formal. She wants to know which file decides how it thinks and writes.

In the Chat SDK × Claude Managed Agents quickstart (`managed-agents/chat-sdk` in the anthropics/claude-quickstarts repository), that file is `setup/agent-config.ts`. It holds the model and the system prompt, the standing instructions given to the agent, and together they make up the research analyst's entire behavior. The agent's name is set there too.

She edits the system prompt and then publishes the change:

```bash
npm run update-agent
```

This pushes the edited config onto the existing agent as a new version. She should not re-run `npm run setup`, because that would create a duplicate agent. The optional `QUICKSTART_MODEL` variable in `.env` overrides the model when either command runs.